**We're moving a feature from the Messages API to Claude Managed Agents. How do we carry over the status lines our users see while Claude thinks?**

Those lines, called thinking titles, won't come along. They are a beta feature that exists only on the Messages API, where you stream the request, set `thinking.display` to `"titles"`, and send the `thinking-display-titles-2026-12-01` beta. A Managed Agents agent has no `thinking` field at all, so there is no display setting to put `"titles"` in.

For the agent version of your feature, build the progress view on session events, which are the way to follow an agent's progress in Managed Agents. Any calls that stay on the Messages API can keep using titles.